**BM25 tool search on the Claude API: query format and length limit?**

The format is natural language, and the limit is 500 characters per query. BM25 is one of two variants of the tool search tool, which lets Claude discover tools in your catalog and load their definitions only when needed. Declare it in `tools` like this:

```json
{"type": "tool_search_tool_bm25_20251119", "name": "tool_search_tool_bm25"}
```

Claude then describes what it is looking for in ordinary words and places that text in the `query` field of its search input. By comparison, the regex variant, `tool_search_tool_regex_20251119`, takes Python `re.search()` patterns of up to 200 characters. BM25 tool search is available on Claude 4.5 and later models.